**Updating runbooks that call the old admin CLI**

Runbooks written for self-hosted Claude Managed Agents 0.18.0 deserve a search for `find-message` before the upgrade. Release 0.20.0 broke that command in the old admin command-line tool, and steps that depend on it fail once the new server is running. Point those steps to the replacement, which is included in the new release's archive under the name `cma-server-admin`.